**Resuming a batch pause with a direct Messages call**

It can be tempting to finish a paused Message Batch turn by calling `/v1/messages`, or to do the reverse. With Resumable Messages (beta) on the Claude API, the rule is to resume where the pause happened. Moving into a batch is ruled out altogether if the turn sets `fallbacks` or `speed`, written `Fallbacks` and `Speed` in C# and Go. A request that crosses endpoints in either direction might fail, and the error is `resumption_token_unusable`.